**Questions and answers: the Dynatrace MCP Server plugin and agent-to-agent use**

*What is the Dynatrace MCP Server?*
It is a Claude marketplace plugin for accessing observability data held in Dynatrace, namely logs, metrics, problems and vulnerabilities, using DQL and Dynatrace Intelligence.

*Is it still being maintained?*
No. Its listing marks it as deprecated and states that the package is no longer maintained.

*What should a team use when another agent needs Dynatrace access?*
The listing directs agent-to-agent use cases to the Dynatrace Remote MCP Server. GitHub Coding Agent and Atlassian Rovo are the two examples it names, and the address it gives is https://www.dynatrace.com/hub/detail/dynatrace-mcp-server/.

*Which of the deprecated server's tools have Davis in their names?*
There are three. Two relate to analyzers, `list_davis_analyzers` and `execute_davis_analyzer`, and the third is `chat_with_davis_copilot`.

*Does the deprecated server offer anything besides query tools?*
Yes, five of its listed tools fall outside the query tools. Messages and events are covered by `send_email`, `send_slack_message` and `send_event`. The list also contains `create_dynatrace_notebook` and `reset_grail_budget`.

*Does the Dynatrace Remote MCP Server have the same tools?*
The marketplace listing does not say. It shows tool names only for the deprecated package and gives just a name and a link for the Remote MCP Server. A team whose agent calls `execute_davis_analyzer` or `send_slack_message` on the deprecated server would need to check the Remote MCP Server's own page for what it provides.